**Detecting a waiting pane, and announcing news without one**

A pane that a Claude Code mod opens unprompted may be held back in a narrow terminal until the user widens the window or opens the pane. The mod learns this from the value its `$.ui.open` call resolves to: `isPlaced: false` with an explanatory `reason` string means waiting, while `{ isPlaced: true }` means the pane is on screen. If the goal is only to tell the user that something is available, no pane is needed, since a toast notification does that job through `$.ui.toast`:

```javascript
$.ui.toast('Your message')
```